**Q: Bare ID string, object, object with `version`: what's the difference in a Claude Managed Agents `predefined_agents` list?**

The first two are equivalent. A plain `agent.id` string is shorthand for `{"type": "agent", "id": agent.id}`, a reference to an agent you created earlier. Neither form floats: without `version`, the reference is pinned to the referenced agent's latest version at the moment the listing agent is created, or when an update sends the list. An update that omits the list keeps the existing pins. The third form, `{"type": "agent", "id": agent.id, "version": agent.version}`, pins the exact version you name. All three work in `subagents.predefined_agents` and `workflows.predefined_agents` under the `multiagent_20261001` type. The feature is in beta, and Amazon Bedrock accepts only the `coordinator` type.